**Flashcards: Claude Managed Agents environments**

An environment sets where an agent's tools and code run: in a cloud environment (Anthropic runs the sandbox) or a self-hosted sandbox (your worker program runs the bash and file tools on your machines).

**Front:** Which beta header does Claude Managed Agents use?
**Back:** `managed-agents-2026-04-01`.

**Front:** What single condition calls for a self-hosted sandbox?
**Back:** Tools must run on infrastructure you control. Without that condition, take the default cloud environment.

**Front:** A developer is new to Managed Agents and unsure. Where should they begin?
**Back:** With a cloud environment, which gives them nothing to host.

**Front:** Does the environment hold the model choice?
**Back:** No. The agent holds the model, prompt and tools, so one definition serves both environment types unchanged.

**Front:** How does a worker authenticate, and who looks after the credential?
**Back:** With an environment key that you operate, along with the worker hosts and their hardening. On Claude Platform on AWS and Claude Models on Google Cloud (Anthropic managed), the platform's credentials replace the key.

**Front:** What do you operate in a cloud environment?
**Back:** Nothing.

**Front:** Does web fetch run in the sandbox?
**Back:** No. Web fetch and web search run on Anthropic's side with either environment type.

**Front:** Is Claude Managed Agents eligible for zero data retention (ZDR)?
**Back:** No, apart from self-hosted Managed Agents (where you run the whole service, not only sandboxes) under Legacy ZDR.

**Front:** When does a session transcript go away?
**Back:** It persists until you delete it, because sessions are stateful resources.